Re-ranking with Claude, meaning an LLM pass that reorders search results, targets cases where hybrid search (vector plus BM25) puts a less fitting chunk at the top. The Claude Academy course on Claude with Google Cloud's Vertex AI gives an example. For the query "what did the eng team do with INC-2023-Q4-011?", hybrid search alone ranked the Cybersecurity section first. The expected leader was the Software Engineering section, since it specifically mentions both the engineering team and the incident.